Getting a GivingTuesday appeal from a plan to a checked draft that sounds like the organization is the job demonstrated in an Anthropic session for nonprofit staff. Grant reports and board updates follow the same pattern, Anthropic's description says. The work is done by the Claude for Nonprofits skills, which that description states staff already have in their accounts. The session is called "Claude for Nonprofits: A Staff Guide to Making Claude Useful on Day One".